A round, in MCP elicitation on specification version 2026-07-28, is a pair: one `input_required` result returned by the server, and the call that answers it. Elicitation is the Model Context Protocol feature through which a server asks the person using Claude for a form answer or a link visit while a tool call is underway. Rounds matter because Claude limits them. In a chat conversation, a server should keep to nine per tool call, or the call can fail.